**Q: Full JSON for a Claude tool with example inputs, please. Do all the examples need the same keys?**

They don't. Here is a complete Claude API tool definition whose two examples differ on purpose:

```json
{
  "name": "get_weather",
  "description": "Get the current weather for a location",
  "input_schema": {
    "type": "object",
    "properties": {"location": {"type": "string"}, "unit": {"type": "string", "enum": ["celsius", "fahrenheit"]}},
    "required": ["location"]
  },
  "input_examples": [{"location": "San Francisco, CA", "unit": "fahrenheit"}, {"location": "New York, NY"}]
}
```

Only `location` is listed in `required`, which makes `unit` optional. The San Francisco example supplies `unit`, and the New York example leaves it out, so Claude sees a valid call of each kind. The `input_examples` array sits beside `name`, `description` and `input_schema` at the top level of the definition.